**When I log out of all sessions in my Claude account, that only covers browser tabs, right? I assumed the desktop app and Claude in Chrome had separate logins.**

It reaches much further than browsers. Logging out of all active Claude sessions, done from Settings > Account on the web, signs you out on every device where you were logged in. That includes web browsers, mobile devices, desktop applications, Claude Code, and Claude in your tools, such as Claude in Chrome and Claude in Slack. The effect is immediate. Your desktop app and Claude in Chrome will both be signed out, and you'll need to authenticate again to regain access. API keys are the exception and aren't affected.